Sometimes a Claude Managed Agents agent should get only a few of the tools that a connected MCP (Model Context Protocol) server offers. The allowlist pattern handles this by disabling everything first and then enabling the chosen tools by name. In this example, `FIRST_TOOL` and `SECOND_TOOL` stand for real tool names:

```json
{
  "type": "mcp_toolset",
  "mcp_server_name": "linear",
  "default_config": { "enabled": false },
  "configs": [
    { "name": "FIRST_TOOL", "enabled": true },
    { "name": "SECOND_TOOL", "enabled": true }
  ]
}
```

The blanket switch is `default_config`, the exceptions live in `configs`, and both belong to the `mcp_toolset`.